The Claude for Government application, Anthropic's FedRAMP High offering, typically receives new Claude models shortly after their commercial release. Administrators choose which models each user can access. A different process applies to Claude in Amazon Bedrock in AWS GovCloud, where AWS authorizes each model separately. The current lists appear in "Model availability in Claude for Government" and "AWS services in scope for FedRAMP."